A training course made of content and quiz modules can be built by asking Claude in natural language. Claude can also update a course's modules and screens, or translate the course into other languages. The tool names `create_academy_course`, `update_course_module` and `translate_course` belong to this academy and onboarding work, and they come with the Oneteam connector, which opens Oneteam's Employee Experience Platform to Claude.